Staff at Noor's engineering consultancy still have their plugins, but on some machines new versions have stopped arriving from the company's git server. Those machines name a certificate file in git's system-level `http.sslCAInfo` setting.

On such devices, Claude Desktop on 3P gives git a copy of that file without the certificate authorities that Claude Desktop distrusts. It does the same with the default file of Apple's git on macOS. Where git uses the copy, a git plugin marketplace (the repository holding `marketplace.json`) can stop syncing if its host's certificate leads only to one of those authorities. Plugins that are already installed stay.

Noor has two fixes. She can give the host a certificate from another authority. To keep the host's current certificate, she can set `http.<url>.sslCAInfo` in git's system-level configuration to a certificate file that lists the authority. Afterward, users click **Retry** in the **Plugins** page banner.